The Messages API, Anthropic's interface for direct prompting of Claude models, is supported on Microsoft Foundry. Its status there is "Available" for all models, with no Claude model excluded. Foundry is one of seven platforms that carry the API, alongside the Claude API and offerings on AWS and Google Cloud.